**Did I misspell something in my thinking config?**

*First week with the Claude API. I get this 400 and keep rechecking my JSON for typos:*

```text
"thinking.type.enabled" is not supported for this model. Use "thinking.type.adaptive" and "output_config.effort" to control thinking behavior.
```

A typo isn't what this message reports. The `enabled` type asks for extended thinking, the deprecated mode with a fixed `budget_tokens` budget, and this `invalid_request_error` says the model you called has no extended thinking.

Migrate the request to adaptive thinking and effort, as the message suggests: set the thinking type to `adaptive`, and control thinking behavior with `output_config.effort`. For reference, the models that support extended thinking are `claude-mythos-preview`, `claude-haiku-4-5-20251001`, `claude-opus-4-6`, `claude-sonnet-4-6` and `claude-opus-4-5-20251101`.